Some Claude Code features cannot work without keeping prompts or completions in storage, and an organization on Claude for Enterprise loses those features automatically when Anthropic turns on Zero Data Retention (ZDR) for it. The switch-off happens in the backend. A future Claude Code feature that depends on stored prompts or completions may end up unavailable to ZDR organizations for the same reason.